A developer looking for a model that works in Claude Code without data retention can pick any model outside the Covered Models group, such as Claude Opus 5.5, since those models stay available under Zero Data Retention (ZDR) on Claude for Enterprise. The ones with data retention requirements are Claude Opus 5.6 and the three Fable models: Claude Fable 5, Fable 5.1 and Fable 5.2.